**"Is not matched by file permission checks" in Claude Code**

This warning, present since v2.1.210, means Claude Code found a `Write`, `NotebookEdit`, `MultiEdit`, or `Glob` permission rule that has a path. The rule can sit in a settings file, in managed settings, or in an `--allowedTools`, `--disallowedTools`, or `--settings` flag value. Claude Code checks file permissions against `Edit` and `Read` rules only, so such a rule is never consulted. The rule is kept and nothing else changes. One exception to the warning: a `Glob` rule in `--allowedTools` is accepted silently.